A developer who uses Claude Code both from the terminal and from a chat panel in the editor has a single saved login behind both, rather than one per tool. That single login is shared between the Claude Code CLI, which is the command-line interface, and the Claude Code extension for VS Code.